The LawVu integration for Claude, which connects Claude to LawVu's platform for in-house legal teams, includes a group of tools for legal matters. Among those named in its Claude marketplace listing are:

- `create_matter`
- `get_matter`
- `get_matter_creation_schema`
- `join_matter`
- `add_matter_status_message`
- `delete_matter_status_message`
- `create_matter_legal_note`
- `delete_legal_note`

Matter management is one of the functions that LawVu says its unified platform combines.